**Q: We have a chat product, and a user asked Claude to scaffold a huge codebase in one reply. Can I turn on the 300k output option for that live request?**

Not for a live call. Extended output, the beta that allows up to 300,000 output tokens, works only on the Message Batches API, which processes requests asynchronously.

The task itself fits the feature. Extended output is intended for long single-turn responses: large code scaffolds, book-length drafts, technical documentation, exhaustive data extraction and long reasoning chains. Submit the job as a batch with the `output-300k-2026-03-24` beta header and collect the result later. Choose a model with a batches ceiling in the output limits table, such as Claude Opus 5.5; Claude Opus 5.6 and Claude Sonnet 5.6 fail above 128,000 output tokens even with the header.